A business owner who already has a job post, an interview guide or an offer letter gets a draft built on that document's structure, provided Phase 2 found it. The same treatment holds whether Claude is writing the post in Phase 3, the guide in Phase 4 or the letter in Phase 5. This shared existing-document rule belongs to job-post-builder, a skill in the Small Business plugin that Anthropic publishes in the anthropics/knowledge-work-plugins repository on GitHub.